**Upgrade memo: moving a research agent from Claude Opus 4.5 to Claude Opus 4.6**

*Current setup.* The agent runs on Claude Opus 4.5 through the Claude API. That model has extended thinking, a fixed thinking budget set with `budget_tokens`, and it has no adaptive thinking. It also supports effort, which works together with the budget. To let the model think between tool calls (interleaving), the agent sends the `interleaved-thinking-2025-05-14` beta, which is the only way to interleave under extended thinking.

*What happens if only the model name changes.* Claude Opus 4.6 still accepts thinking type `"enabled"`, but extended thinking is deprecated on it. The larger problem is the beta: it has no effect on Opus 4.6, where only adaptive thinking interleaves. The agent would lose its thinking between tool calls.

*Decision.* We replace `budget_tokens` with adaptive thinking and effort, both of which Opus 4.6 supports. This is the migration path for requests that set a budget. Extended thinking follows the same rules as adaptive thinking for thinking blocks, display, streaming and billing.

*Alternatives that we looked at.*

- Claude Sonnet 4.6 supports extended thinking (deprecated), adaptive thinking and effort. The beta does interleave on it, but that use is deprecated too, and adaptive thinking is the replacement.
- Claude Mythos Preview supports all three features.
- Claude Haiku 4.5, which handles our short lookups, has neither adaptive thinking nor effort. It stays on `budget_tokens` with the beta, which interleaves on that model, as it does on Claude Sonnet 4.5, Claude Opus 4.1, Claude Opus 4 and Claude Sonnet 4.

Extended thinking remains in our code only where adaptive thinking isn't available.